A company that wants to extend this program to its own customers needs Anthropic's approval to do so. Without that approval, use stays internal to the organization. This internal-use restriction is one of the limits to review before applying in Anthropic's Verification Portal for Enterprise Frontier Safeguards (EFS), which is in beta.